Margaux, an accountant in Lyon, has taken on a new client whose suppliers are all small French firms. She wants to confirm basic details about them while working in Claude, and she wants those details to come from an official record instead of each firm's own website.

The Claude marketplace on claude.com lists a plugin made for this: Contract-Factory — Sociétés & SIREN. It lets users look up official data on French companies, and that data is drawn from France's National Business Register, known in French as the Registre National des Entreprises, or RNE. The listing's tagline sums it up as "Infos officielles des entreprises françaises (RNE)". To use it, Margaux opens the plugin's marketplace page and selects "Add to Claude". She can then search for a supplier by its name or by its SIREN number.